**Q: Got 3008 joining a Zoom Video SDK session. That's a wrong password, isn't it?**

Close, but a wrong password is 3009. Code 3008 is `Session_Need_Password`, and the fix is to provide the password. Both belong to the session errors, numbered from 3000 in the Windows troubleshooting guide of the Zoom plugin for Claude:

- 3001, `Session_Join_Failed`: check the session name and token.
- 3002, `Session_No_Rights`: check permissions.
- 3003, `Session_Already_In_Progress`: leave first.
- 3005, `Session_Reconnecting`: wait for the reconnect.
- 3008, `Session_Need_Password`: provide the password.
- 3009, `Session_Password_Wrong`: check the password.